Each quarter, the team behind a museum audio-guide chatbot holds a retrospective on the messages Anthropic asked it to investigate. The plan is to pull everything from the S3 bucket the week before the meeting.

That plan works for only some of the files. In the Amazon S3 Case bucket used by Enterprise Frontier Safeguards (beta) on Claude Platform, expiry depends on the prefix. Safety Case files (the investigation requests) in `review-cases/`, Safety Notices in `review-notices/`, and the team's responses in `review-responses/` expire after 2,555 days by default, about 7 years. Transcripts, the readable copies of messages in `transcripts/flagged/`, expire after up to 30 days.

A case from early in the quarter will still have its file and response, but its Transcripts will have expired. The team should copy any Transcript it wants for the retrospective to other storage during the review.